**If Claude runs `sed -i` on a file and I don't like the result, `/rewind` will restore it, right?**

Not from Claude Code 2.1.309 onward. That release changed how `sed -i` is handled. The command now gets the standard Bash prompt and runs exactly as written. Before the change, Claude Code presented it as a simulated file-edit preview.

The consequence is that a `sed -i` edit is treated like other edits made through Bash, and `/rewind` no longer restores it. When you see the Bash prompt for a `sed -i` command in 2.1.309 or later, keep in mind that rewinding will not bring back the file's earlier contents.